**Why Claude Fable 5 may be missing from Claude Code**

An organization with zero data retention (ZDR) for Claude Code cannot use models that need 30-day data retention in Claude Code, unless Anthropic has given it express authorization. Those models are called Covered Models, and Claude Fable 5 is one of them. Apart from that restriction, a Claude Enterprise organization that has applied the HIPAA configuration, the setting that extends Anthropic's Business Associate Agreement (BAA) to local sessions, can use Covered Models in local Claude Code and Cowork with BAA coverage.